**`claude doctor` and Remote Control**

`claude doctor` is a Claude Code command whose output includes a Remote Control section. That section names what is currently blocking Remote Control, the feature that pairs a live session with your claude.ai account. It is useful with an LLM gateway (an organization's proxy to the model provider), since Remote Control is unavailable while `ANTHROPIC_API_KEY`, `ANTHROPIC_AUTH_TOKEN`, or an `apiKeyHelper` is active, or while `ANTHROPIC_BASE_URL` points at a non-Anthropic host.

```bash
claude doctor
```